There are three places for the private key that signs agent identity tokens on a self-hosted Claude Managed Agents server. A file is one, such as `/run/cma-server/agent-identity/signing-key.pem`, which the settings file references as `key_file`. Your secret manager is another, selected with `key_secret`. The third is AWS KMS or Google Cloud KMS, selected with `kms_key`. The last two suit operators who want the key kept out of files.